A subagent configuration on the Claude API is evaluated as one unit. Subagents are separate requests that each handle an independent subtask. Their model and effort are picked to match the subtask, as a choice distinct from the main agent's settings. The verdict on that choice comes from the entire task's seconds, quality and cost, not from the subagent's own numbers. Any cost limit that the user has set applies to the main agent and its subagents added together.